Island commuters ask a ferry company's Go assistant about departures. Claude consults a timetable function while its answer appears live. The developer has sketched a hand-written loop that pieces together every message and dispatches every function request, and wonders whether all of it must be written by hand.

The Claude API Go SDK has a beta feature for streaming with tools: the streaming tool runner, created with `NewToolRunnerStreaming` under `client.Beta.Messages`. It takes over both jobs in the sketch, building each message and running that message's tool calls.

```go
runner := client.Beta.Messages.NewToolRunnerStreaming(tools, anthropic.BetaToolRunnerParams{BetaMessageNewParams: params, MaxIterations: 5})
for events, err := range runner.AllStreaming(ctx) {
    if err != nil { log.Fatal(err) }
    for event, err := range events {
        if err != nil { log.Fatal(err) }
        fmt.Print(event.Delta.Text)
    }
}
message := runner.LastMessage()
```

`tools` is a `[]anthropic.BetaTool` containing the timetable lookup, and `params` is a `BetaMessageNewParams`.